The Usage and Cost Analytics API is in beta, and requests to it need a specific header. Anthropic names that header as follows:

```
analytics-usage-cost-2026-08-24
```

The API reports token usage and cost for Claude Console and Claude Enterprise organizations, and it became available in beta on October 29, 2026.